**Lecture notes: a lasting move versus a daily trigger in Claude usage metrics**

A session metric can be tied to a lasting change in a chat or to what happened on a given day. The Claude Enterprise Analytics API has used both approaches for chats in Chat and Cowork unified, and November 20, 2026 marked the start of the switch from the first to the second.

*The earlier approach.* A chat became a session once it moved into a Cowork cloud session, the sandbox in which Claude runs code. The status persisted, so the chat counted as a session on later days too. Uploading certain types of files could be enough to cause the move.

*The November 20 approach.* Each UTC day was judged separately. The session began at the first successful action of one of three kinds by Claude in the chat: running a Bash command, creating a file, or editing a file. It lasted until that UTC day ended.

*Effects in the List User Activity endpoint.* The object `chat_cowork_unified_metrics` contains `chat` and `sessions`. After the switch:

- `sessions.distinct_session_count` could rise, although for some users it could fall.
- `chat.distinct_conversation_count` could rise, because any day with a message counted the chat there, including a message that was itself counted in `sessions`.
- Artifact counts could shift between the two objects.

*The transition.* Chats were converted gradually, and existing chats could be converted later than new ones. An unconverted chat stayed under the earlier approach. The API exposed nothing that showed which rule applied to a chat, and activity from before a chat's conversion was not recounted, so data from the rollout period could mix both definitions.